# Troubleshooting: behavior that changed in Claude Code 2.1.286

Each entry below traces a symptom to a change in Claude Code 2.1.286 (September 30, 2026). Run `claude --version` first to confirm what is installed.

**A shell command stops at its timeout in a `--bare` session.**
This is expected. The release changed `--bare` so that no background tasks start, and a command that reaches its timeout stops. Earlier, it moved to the background.

**An MCP server is missing in a `--bare` session.**
Since 2.1.286, `--bare` connects only the MCP servers that are named on the command line. Name the server there. The flag also sends the model no system reminders.

**A failing API call gives up.**
The release put one retry limit over a whole model call. With the default retry settings, a call that keeps failing sends at most 14 requests. That ceiling is stated for the defaults only.

**The context window seems smaller after a switch to a fallback model.**
Read the model fallback notice. The release improved it to say when a fallback dropped the context window from 1M to 200K tokens. The autocompact-thrashing error received the same wording, so check that message too if it appears.

**A plugin install from an npm source is refused.**
Look at what the source points to. Version 2.1.286 changed plugin installs to refuse npm sources that are git repositories or folders. It also limited plugin dependencies to registry packages, so a dependency that is not a registry package is not installed.